**Q: Just clicked Connect on Linear in Claude Tag. How can I check it worked?**

Ask Claude. Go to a channel where the Linear connector is on, start a new thread, and send:

```text
@Claude what can you access from this channel?
```

Claude replies with a list of what it can reach from that channel, and Linear shows up in it once the connector is live. Run the check in a new thread, since new Claude Tag threads pick up the connector on their own, whereas in an existing thread you have to ask Claude to use Linear by name.